**Telling a blocked thread from a finished one**

When all progress depends on a call that you must answer, the thread goes idle with `requires_action`. To learn which calls are pending at that instant, read `stop_reason.event_ids`, an array that lists them all. When the agent has read everything and is waiting without any open script, the idle thread reports `end_turn`, and an interrupt from you gives that value too. Both conditions are those of a Claude Managed Agents session that uses async tools, which are in beta.